More slices mean more bookkeeping, and too few cases per slice make scores noisy, so no single way of dividing prompts suits every eval of a Claude app. The claude-api skill's hill-climbing workflow looks first at how many cases exist. It then asks what minimum arrangement gives a reliable score on held-out cases, those never read by the analyzer that proposes changes. The options run from no split for small sets, through the default train/test, to an optional validation slice at roughly 150+ cases. The recommended pick is the lightest split structure that suffices.